# Handover letter: running EFS onboarding on Amazon Bedrock while I'm away

Hi Dana,

You're covering Enterprise Frontier Safeguards (EFS) onboarding, where we set up each customer who reaches Claude through our Bedrock account. We repeat the whole sequence for every end customer who uses EFS, and it starts only after their S3 bucket and KMS key are chosen or set up. Stop and read Anthropic's guidance on other kinds of end customer first if the customer already has a user profile, buys API access from us, or serves Claude to their own customers.

Once Anthropic has approved the customer's user profile (the `uprof_` record identifying them), create a project for them alone and save its ID and ARN:

```bash
aws bedrock create-project \
  --name example-co \
  --data-retention mode=aws_review \
  --region us-east-1
```

Never hand an existing project or profile to a different customer, even an idle one.

Next, request a fresh application token for that project. It's good for about an hour, so be ready to use it.

```bash
aws bedrock start-trusted-access-program-project-application \
  --program-identifier anthropic-efs \
  --project-identifier "$PROJECT_ID" \
  --region us-east-1
```

Put the returned `applicationToken` in `APPLICATION_TOKEN`.

The link itself is an Anthropic API call: a POST to `/v1/user_profiles/{profile_id}/providers/aws/bedrock_workspaces`, with `workspace_arn` and `application_token` in the body and the beta header `anthropic-beta: user-profiles-bedrock-workspaces-2026-10-21`. Don't hunt for an SDK method, since there isn't one and we send a custom request. It needs an Organization Admin's credential, so make sure you have one before you fetch the token.

Thanks,
Ravi